A community of 5000+ in-house counsel, meaning lawyers who work inside organizations, stands behind one of the plugins in the Claude marketplace. That membership figure is self-reported, as is the community's statement that it is the leading one of its kind. The community making both claims is The L Suite, and the plugin that it makes is TopCounsel, which recommends outside counsel.